**How Pendo Arrived at Claude Managed Agents: A Timeline**

This sequence follows the account that Zain Lakhani, Chief AI Officer of the product analytics company Pendo, gave in a customer Q&A with Anthropic about Novus, Pendo's product for detecting and fixing usability issues in applications.

**Starting elsewhere.** Pendo began with a different AI provider and tried to build its own agent harness.

**Building alone.** Lakhani said Pendo spent about three months trying different homegrown solutions, which did not work for the company. Without Managed Agents, Pendo owned all the infrastructure around the agent. Sessions sat on disc, and every interaction meant locating, retrieving, uploading and re-downloading them. The shared memory layer demanded the same kind of manual work.

**An internal clue.** Pendo noticed that nobody on its engineering team used that other provider for their own coding. The company looked at Claude Code and from there found Claude Managed Agents, a suite of composable APIs for building and deploying cloud-hosted agents at scale.

**Production in about three days.** Managed Agents supplied session management, shared memory and sandboxing, all gaps that Pendo had previously filled itself. Lakhani summed it up as "Three days versus months of trying to build it ourselves."

**Evaluation.** Lakhani said evaluation results made the decision clear. Actual product managers went through the agent's results line by line and answered yes or no, in place of synthetic benchmarks, and the agent reached a 90%+ success rate. He called this a much harder bar than a benchmark score, since those PMs are the people who would reject the output in production.

**Overall build time.** Anthropic's Q&A gives 3 months as the time Pendo took to build an AI-native product processing billions of data points, using Claude Managed Agents and Claude Code.